Most stand-in records in a recruiting firm's checker close without a sound, and the developer wrote the closing step to notify nobody. One kind of closure should reach a person.

In the daily Security posture check for the Compliance API on Claude Platform, a row 9 placeholder is stored when the newest Activity Feed activity is `attested`, `changed`, or `renewed` with `accepted_risk`, while the endpoint shows `attestation` as `null` and `status` as `passed`, `matches_profile`, or `exceeds_baseline`. The placeholder resolves when the attestation shows, among other ways. If it shows as `failed_check_accepted_risk`, flag it for review once, because the risk is now in effect. The closing step needs a branch for that `status`, and it should raise a single flag, not a new one on every later run.